**How the MCP connector links Claude to remote tools**

The MCP connector is a beta feature of the Claude Messages API. With it, Claude calls tools that live on a remote MCP server, and Anthropic opens the connection to that server on its own side. The developer describes the server in the request, and the API does the connecting.

Turning the feature on takes the beta flag `mcp-client-2025-11-20`, sent through `client.beta.messages.create(...)`. Go programs have a typed constant for the flag, `anthropic.AnthropicBetaMCPClient2025_11_20`. An earlier Go constant ending in `2025_04_04` is deprecated.

A request describes the remote tools in two places, and both are mandatory. The `mcp_servers` array holds connection definitions, and each one gives a `type` of `"url"`, the server's `url`, a `name`, and optionally an `authorization_token`. The `tools` array holds an entry of type `mcp_toolset`, which points back at a server through `mcp_server_name`.

```json
{
  "mcp_servers": [
    {"type": "url", "url": "<server URL>", "name": "<server-name>", "authorization_token": "<optional>"}
  ],
  "tools": [
    {"type": "mcp_toolset", "mcp_server_name": "<server-name>"}
  ]
}
```

The name is the link between the two arrays. A toolset's `mcp_server_name` has to equal the `name` of one of the listed servers. The pairing is also counted from the server side: each server needs exactly one toolset that refers to it, so a request with three servers carries three `mcp_toolset` entries. A request that lists a server and leaves out the toolset entry fails with a validation error.